**Q: My Zoom web meeting seems to join fine, but all I see is my own app's shell and a blank area. Where did the meeting go?**

It may be rendered but covered. The Meeting SDK troubleshooting guide in the partner-built Zoom plugin for Claude says your single-page app (SPA) layout, modals or fixed headers can hide the Zoom UI. Of the SDK's web views, this applies mostly to Client View, and occasionally to Component View if the container is mis-sized or overlaid. The Client View fix makes the root container, `#zmmtg-root`, fill the viewport and sit above your app shell:

```css
#zmmtg-root {
  position: fixed !important;
  top: 0 !important;
  left: 0 !important;
  right: 0 !important;
  bottom: 0 !important;
  width: 100vw !important;
  height: 100vh !important;
  z-index: 9999 !important;
}
```